**Self-written summaries: the compaction method without an extra beta header**

A self-written summary is text that your code produces to replace a conversation's history on a Claude message thread (beta). It travels as an ordinary entry in `messages` on a new create request, which also carries `system` and `tools` and is marked like this:

```json
"thread": {"type": "create"}
```

Nothing beyond the threads header, `message-threads-2026-08-12`, has to be enabled for the summary. The method is usable with every model and on every platform that supports message threads.